**Q: Duplicate agent messages print to my console after every reconnect to a Claude Managed Agents session. I replay the history in C# and then read the new stream. How do I dedupe?**

Dedupe by event ID. On a reconnect the new stream is opened before the history is read, so an event can reach you through both. Keep a set of the event IDs that you have handled. After you answer the waiting calls from the history, enumerate the new stream with `stream.Enumerate()` and skip any event whose ID is in that set.

Be careful about what goes into the set: history events with no `ProcessedAt` are ignored during catch-up and must not be recorded as handled.